**Giving a slow git server more time on a Claude Code self-hosted runner**

A git server preparing the pack for a large repository can report climbing progress before sending any data. Self-hosted Claude Code runners from v2.1.295 (Team and Enterprise public beta) tolerate that for ten minutes per attempt by default. You can choose anywhere from 2 to 30 minutes, since whole numbers are clamped to `120000` through `1800000`, or use `0` or `off` to drop the allowance so the fetch ends after two dataless minutes. The environment variable is `CLAUDE_RUNNER_FETCH_SERVER_PROGRESS_CAP_MS`:

```bash
export CLAUDE_RUNNER_FETCH_SERVER_PROGRESS_CAP_MS=1800000
```